**Q: Sessions for our Claude Managed Agent won't even start in a `limited` environment. HTTP 400, and the message names hosts. We never call those hosts from our own scripts, so why does it care?**

Check whether those hosts belong to MCP servers the agent declares. Under `limited` networking, an agent that declares MCP servers needs the environment to grant access to them. Without that access, session creation fails with a 400 naming the blocked hosts.

Either of these environment settings fixes it:

- Set `allow_mcp_servers: true`.
- List every MCP server domain in `allowed_hosts`.

If you take the second route, include all of the MCP domains and not just some. You can stay on `limited`, since `unrestricted` networking is meant only for agents that must reach hosts you can't list in advance.